A cloud architect's company has a Claude Platform on AWS workspace, and she wants employees' Claude Desktop to send its model requests there. The organization runs a third-party (3P) deployment, and she needs to know which settings select that service.

Claude Desktop v19.9903.0 (2026-12-10) added Claude Platform on AWS as an inference provider, meaning the service that runs the model for the app, in 3P deployments. Three settings are involved:

- `inferenceProvider`, set to `anthropicAws`
- `inferenceAnthropicAwsRegion`, for the region
- `inferenceAnthropicAwsWorkspaceId`, for the workspace ID

She sets `inferenceProvider` to `anthropicAws` and fills in the region and workspace ID with her company's values. A few days later, v19.28495.1 (2026-12-15) also added Claude Platform on AWS as an inference provider in the Admin Console.